`npi_lookup`, a tool in Claude's NPI Registry connector, retrieves a complete provider record from a National Provider Identifier (NPI) number. The record includes credentials (MD, DO, RN, PA-C, etc.), primary specialty/taxonomy codes, state license numbers, practice addresses, phone numbers and enumeration status. The license numbers are what the provider reported and do not prove that a license is active; the state licensing board confirms that.